# Comparing Twinkle Hub's Coverage by Jurisdiction

Twinkle Hub, an open data plugin in the Claude marketplace, does not list the same kinds of records for every place it covers. Legislative records show the differences most clearly.

| Jurisdiction | Legislative records in the Twinkle Hub listing |
|---|---|
| United States | Congress: bills, votes and members |
| United Kingdom | Parliamentary bills and members |
| Taiwan | Bills, interpellations, floor votes, attendance and full-text gazette search |
| Hong Kong | Legislative Council Hansard and bills |

An interpellation is a formal question put to the government by a legislator, and Hansard is the official record of a legislature's debates. Taiwan's entry is the most detailed of the four: its gazette search reaches down to a single motion, together with that motion's proposers and co-signers. Votes are named for the United States and Taiwan, while the United Kingdom entry names only bills and members for Parliament.

Beyond the legislature, the entries diverge further. For the United States, Twinkle Hub also lists the Federal Register, SEC filings, Federal Reserve data, Census data, federal spending and the US Code. The United Kingdom entry adds food hygiene ratings and the national data catalogue. Hong Kong's adds Monetary Authority data and spatial layers.

The three remaining jurisdictions have short entries that name no parliamentary records. South Korea is listed with statutes and court precedents. Japan and Singapore are each listed with their national open data catalogues.